**Q: I remember reading that Insight Timer has around 3 million users. Is that what its Claude marketplace listing says?**

No, the figure is much larger. The Insight Timer listing in the Claude marketplace says the service is used by 32 million people worldwide. The same listing describes Insight Timer as home to "the world's largest free library of meditation, sleep tracks, breathwork, music, and spiritual talks." Both the user count and the claim about the library's size come from the listing itself. The library it describes covers five kinds of content, and the listing calls that library free.